The distance between wishing a tool existed and being able to build it oneself is "actually much smaller than people realize," in the view of one non-technical marketer. His reasoning was a before-and-after comparison: an ad workflow like his would probably have required a team of engineers a few years earlier, whereas a tool like Claude Code lets him go out and build it himself. The speaker is Austin Lau, a growth marketer at Anthropic, quoted in the company's January 26, 2026 article on its Growth Marketing team.